Sofia looks after the dashboards for her company's Claude Code self-hosted runners. Developers complain about slow starts, yet she can't see whether new or re-opened sessions are the ones waiting, or how often a session never gets a runner.

Claude Code 2.1.328 (November 19, 2026) added two orchestrator metrics that answer those questions:

```
claude_code_self_hosted_orchestrator_session_queue_wait_by_reason_seconds
claude_code_self_hosted_orchestrator_sessions_given_up_total
```

The first was added to the orchestrator's `/metrics` so that a re-opened session's wait can be told from a new one's. The second counts, by cause, how often Anthropic gave up starting a runner for a session.

Sofia charts the queue wait metric to find which kind of session is slow. She tracks the given-up counter to learn which cause is behind the sessions that never got a runner.